On-demand mode is a way of operating runners, the processes that pick up sessions, in Claude Code self-hosted environments. It relies on an orchestrator, which watches for queued sessions, starts a runner as sessions arrive and stops runners when work finishes. The effect is that capacity tracks demand. The other available mode is fixed.